**Design note: running Managed Agents sandboxes on a GKE cluster with Cloud DNS**

*Scope.* We will host Claude Managed Agents (beta) sandboxes on Google Kubernetes Engine (GKE) with Anthropic's `cma-sandboxes` Helm chart. Its dispatcher starts one pod for each session.

*Cluster prerequisites.* The chart depends on the Agent Sandbox controller, which on GKE means the Agent Sandbox add-on. It also needs gVisor nodes and a network plugin that enforces NetworkPolicy. Our namespace must carry Restricted Pod Security Standard labels and hold two items: the dispatcher's TLS certificate, and a Secret with the environment ID and environment key.

*Version policy.* Supported versions are GKE 1.35, or 1.36.3-gke.1767000 or a later 1.36 version. An automatic upgrade to the next minor version can make sandboxes fail, so the chart requires a maintenance exclusion that blocks minor version upgrades. The exclusion is temporary: it can last no longer than the end of support for the cluster's minor version. We must upgrade the cluster ourselves before it lapses, using the GKE upgrade steps in the install guide in the `anthropics/anthropic-cli` GitHub repository.

*DNS.* Our Standard cluster shows Cloud DNS in the **DNS provider** field of its Google Cloud console page, so `cma-values.yaml` includes this top-level entry:

```yaml
gke: {dns: cloudDns}
```

The value is the same with or without NodeLocal DNSCache, and it also applies to Autopilot clusters, which use Cloud DNS. A cluster on kube-dns without the cache would need no `gke` entry.

*Decommissioning.* We stop the dispatcher and delete the sandboxes before removing the chart, following the order in the install guide's Removal steps. A bare `helm uninstall` is prohibited, because it strips the network policies from sandboxes that are still running.